Sometimes a client review prep doc has no line about held-away alternative investments at all, not even a "pending" marker or a remark that no alts platform is connected. This happens in two situations: no alternative investment platform is connected, or the only one is already being read for its holdings elsewhere in the doc. The omission is deliberate, because the `/pre-meeting` skill in Anthropic's Claude for Financial Advisors plugin treats its held-away alts check as optional.